Lena maintains the MCP server for a catering marketplace's Claude connector. Her server refused a tool call and named a single extra permission, yet her authorization logs show that Claude then asked for more than that one. She wonders where the others came from.

This is how step-up re-authorization works, the flow in which a `403` with `error="insufficient_scope"` makes Claude ask a signed-in user for further consent. The scopes that Claude requests are the union of two sources. The first is the `scope` parameter of the `403` challenge. The second is the discovery scope, which is the `scope` parameter on the server's initial `401` `WWW-Authenticate` response, or the `scopes_supported` field of its protected resource metadata if the server doesn't send one.

If Lena's initial `401` names `profile` and her `403` names `orders:write`, Claude requests both. To trace an unexpected scope, she should inspect those two places.